A developer at an architecture firm is writing a small Python admin screen for the documents his team stores with the Claude API. Staff need to add a document, see what is there, and remove old drafts, and so far he has tracked all this in a spreadsheet.

The Files resource of the Anthropic Python SDK has a method for each job:

```python
meta = client.files.upload(**params)     # POST /v1/files
page = client.files.list(**list_params)  # GET /v1/files
gone = client.files.delete(file_id)      # DELETE /v1/files/{file_id}
```

Adding a document with `upload` returns a `FileMetadata` object. The `list` call returns `SyncPageCursor[FileMetadata]`, a page type holding the same kind of record, which can replace his spreadsheet. Removing a draft with `delete` takes the file's ID and returns a `DeletedFile`. Throughout, `client` is the SDK's client object, and the two dictionaries hold keyword arguments.